**`TaskCreated` hook event (Claude Code)**

`TaskCreated` is a Claude Code hook event that runs while a task is being created through the `TaskCreate` tool. A hook is a user-defined handler, such as a shell command, that Claude Code executes automatically at a given point in its lifecycle. Attaching one to `TaskCreated` gives a project control over new tasks: the handler can enforce a naming convention, insist that a task carries a description, or stop certain tasks from being created at all.